Tracking changes to the people on a Zoom account over WebSockets means watching for additions, edits, removals, deactivations and activations. The Zoom plugin, a partner-built Claude plugin, assigns one event to each case in its WebSockets event reference. An activation arrives as `user.activated` and a deactivation as `user.deactivated`; removing someone from the account yields `user.deleted`, changing their details yields `user.updated`, and adding someone new yields `user.created`.